**What's the minimum I must add when constructing an `HttpRequest` by hand?**

*I want to unit test an interceptor without a real client. Our old tests set only the HTTP method on the builder. We're now on the Claude API Java SDK release for API version `2026-10-21`.*

Add a base URL. Setting only the method was enough in v2, but in this release `build()` throws an `IllegalStateException` when the builder has no base URL. A request that builds successfully looks like this:

```java
HttpRequest request = HttpRequest.builder()
    .method(HttpMethod.GET)
    .baseUrl("https://api.anthropic.com")
    .build();
```

The requirement matters for requests that you construct yourself, such as test inputs for an interceptor. Requests that the SDK builds already had a base URL before the upgrade.